**Why a six-week discovery took days**

A finance controller reviewing a modernization budget asked how an analysis phase could possibly shrink from weeks to days. PwC partner Ussama Baggili made that claim in Anthropic's customer Q&A: legacy code analysis engagements that used to take six weeks took about two and a half days with Claude Code. His explanation lies in the discovery process, which typically required significant effort to collect and manually review documentation, interview stakeholders, review findings, iterate over interim deliverables and shape the recommendation. Baggili said the agent can perform the majority of these activities. He added that the change has made his team very credible with clients.